**What arguments does `getStatelessWalletsPositions` need, and what comes back?**

In the TRES GraphQL API, `getStatelessWalletsPositions` requires two parameters: `walletIdentifiers`, an array of wallet addresses, and `platform`, which must be an enum value such as `ETHEREUM`, `POLYGON` or `ARBITRUM`. The `tres-asset-balance-validation` skill in the TRES Finance plugin for Claude Code shows this call:

```graphql
query {
  getStatelessWalletsPositions(
    walletIdentifiers: ["0x..."],
    platform: ETHEREUM,
    application: "aave-v3"
  ) {
    walletIdentifier
    displayName
    positionType
    platform
    children {
      symbol
      amount
      assetIdentifier
      fiatValue
    }
    fiatValue
    id
  }
}
```

Each result includes `walletIdentifier`, `displayName`, `positionType`, `platform`, `fiatValue`, `id` and `children`, whose entries hold `symbol`, `amount`, `assetIdentifier` and `fiatValue`. The skill lists the `application` protocol filter as optional but warns that results are empty without it.